Marcus juggles half a dozen coding sessions, most of them tied to pull requests that already exist. He keeps a sticky note matching sessions to PR numbers, and he used to squint at lines of raw tool output to guess what each session was doing.

Agent view in Claude Code, opened with `claude agents`, replaces the sticky note. Claude Code 2.1.205 (July 8, 2026) made sessions that edit, merge, comment on or push to an existing PR link that PR in `claude agents`.

The same release changed how rows read. Each row showed a colored state word and a headline written by a classifier instead of raw tool call text. The peek, a quick look into a session, began opening with full status, including the exact ask for blocked sessions.

```
claude agents
```